`BetaManagedAgentsBedrockMemoryStore` is the object returned when a Managed Agents memory store is created through the Claude API beta on Amazon Bedrock. Its `type` is `"memory_store"`. The remaining fields are `id`, `name`, `description`, `metadata`, `backend`, `created_at`, `updated_at`, `archived_at`, `created_by` and `resource_arn`.

```json
{
  "id": "memstore_01Wf3kQ8tZxB2mVr7HcJ4aNd",
  "archived_at": null,
  "backend": {
    "type": "managed"
  },
  "created_at": "2026-03-15T10:00:00Z",
  "created_by": {
    "arn": "arn:aws:iam::111122223333:role/ExampleRole",
    "role_id": "AROAEXAMPLEID",
    "type": "role_actor"
  },
  "description": "Per-user preferences and project context.",
  "metadata": {},
  "name": "User Preferences",
  "resource_arn": null,
  "type": "memory_store",
  "updated_at": "2026-03-15T10:00:00Z"
}
```